Scope, in the `/claude-api cost-optimize` workflow, defines which code a Claude API cost audit covers. When the request names files or directories, those are the scope. When it names none, the scope is every place the project calls the Claude API, which includes request builders, agent loops and batch jobs. Scope is one of three items fixed in Step 0, alongside the quality bar and the baseline cost per task.